**I believed Claude Managed Agents picked up all the Console's org-wide web settings together on October 20, 2026. My logs suggest search changed earlier. Am I misreading?**

Your logs fit the actual rollout. Claude Managed Agents adopted the organization settings on the Claude Console's **Capabilities** page in three steps during 2026:

- **October 6:** sessions began following the **Allow web search** setting.
- **October 14:** sessions began following the organization's web search domain restrictions.
- **October 20:** Anthropic announced that the `web_fetch` tool followed the organization's web fetch domain restrictions.

The two web search dates were reported in the October 20 announcement, which probably explains the mix-up. The organization's domain restrictions apply together with the `allowed_domains` or `blocked_domains` list on the agent's own tool.